A Mac user wants her scripts kept off every host except GitHub, and she would rather not enumerate every folder they touch. She asks whether the sandbox can fence in only the network.

Anthropic Sandbox Runtime (srt) has a top-level `default` option that decides what happens to whatever no part of the configuration names. It is `"deny"` by default or `"allow"`. `"allow"` is macOS only and needs `network.default: "deny"`, the only value that key takes.

```json
{
  "default": "allow",
  "network": {
    "default": "deny",
    "allowedDomains": ["github.com"],
    "deniedDomains": []
  },
  "filesystem": { "denyRead": [], "allowWrite": [], "denyWrite": ["~/.aws"] }
}
```

The srt README warns that `"allow"` stops a command from reaching other hosts, but not from writing a file that later runs outside the sandbox, such as a shell startup file.